**Q: One of my MCP tools returns screenshots. When I call it through the Claude API's MCP connector, is there a way for Claude to actually get the image?**

There is, in beta. Images from MCP tools launched for the MCP connector on December 18, 2026. To opt in, send the `mcp-client-2026-11-21` beta header with your request.

With that header, two things happen. Claude receives the images that the tool returns, so your screenshots reach the model. The API response also includes those images in the `mcp_tool_result` block, which holds the tool's result. If your code parses that block, make sure it can handle images there once you add the header.